On Monday morning the Mac and Linux users at Devon's design agency all lose their remote connections in Claude Desktop. On Friday he had added the path of a Windows `ssh` program to the central configuration, intending it for the Windows PCs.

Claude Desktop's `sshTransport` and `sshClientPath` values control which SSH client SSH remote sessions use. When they come from a bootstrap server or the Enterprise Admin Console, they also reach the macOS and Linux devices that the server or console serves. On those devices a Windows path in `sshClientPath` makes SSH connections fail. A `sshTransport` value of `builtin` switches them to the built-in client as well.

Devon's agency uses a bootstrap server, so he changes it to return values meant for Windows only to Windows devices, and the Windows path no longer goes to the Macs and Linux machines.